Routers, A/B tests and fallback logic can move a Claude API conversation from one model to another between turns, for instance from `claude-opus-5-6` to `claude-sonnet-5-6`. Since each model has its own prompt cache, a cached conversation should stay on one model throughout. With cache diagnostics enabled through the `diagnostics` request object, a switch of this kind appears in the response as a `cache_miss_reason` whose `type` is `model_changed`.